**Tool-agnostic plugins**

"Tool-agnostic" is the term that CONNECTORS.md, a file of the productivity plugin in the anthropics/knowledge-work-plugins repository, uses to describe plugins. It means that a plugin describes its workflows in terms of categories of tool, such as chat, project tracker and knowledge base, rather than in terms of specific products. A workflow step therefore refers to the kind of tool it needs, for instance a knowledge base, without naming a particular vendor's product.